**My key reads the Activity Feed fine. Is that enough to also pull current Security posture results for comparison?**

Only if it carries the right scope. Reading the Compliance API's Activity Feed takes `read:compliance_activities`, while the Security posture endpoint takes `read:compliance_org_data`. A job that compares stored attestation activities with current results uses both, so its Compliance Access Key needs one of these setups:

- `read:compliance_org_data` for the endpoint together with `read:compliance_activities` for the Activity Feed
- `read:org_audit`, which serves for both

In either setup, the Compliance Access Key must also cover the organization that you are checking.